Because Claude executes code when it filters search results, a developer might expect to declare the `code_execution` tool or to pass a beta header first. Neither is required on the Claude API. Choosing a web search or web fetch version dated `_20260209` or later is enough, on Claude 4.6 and later models including Fable and Mythos. Those versions have the behavior built in and activate it automatically, under the name dynamic filtering.

```json
{ "type": "web_fetch_20260318", "name": "web_fetch" }
```